**Q: Solo developer with a personal Claude Console login. I can't find a way to make an Admin API key so I can try the Rate Limits API. Is something broken?**

Nothing is broken. The Rate Limits API is part of the Admin API, and an individual Claude Console account can't create an Admin API key. You first have to set up an organization on the Organization settings page of the Claude Console, at `platform.claude.com/settings/organization`.

If the company you work for already has a Claude Console organization, you can use the Admin API with that organization. One route is closed: the Admin API isn't available to organizations on the claude.ai Team plan, so the Rate Limits API isn't available to them either.